Unpaid invoices, payroll and contracts are the business chores Anthropic names for its proactive agent. The agent locates invoices that have not been paid and writes draft reminders, readies contracts for sending, and prepares payroll, which is left for the user's review. It covers some of the work of running a business, and it is called Claude Duet, a research preview on Opus 5.5.